Where an integration of the Zoom Video SDK UI Toolkit runs into trouble depends partly on the framework. App Router and `basePath` are the spots to watch in Next.js, while module imports and AOT are those in Angular. Reactivity and lifecycle cause issues in Vue, and SSR, hydration and cleanup do so in React. This breakdown comes from the ui-toolkit skill of the partner-built Zoom plugin in Anthropic's knowledge-work-plugins repository.